**After Claude Code compacts a long conversation, does Claude still have my list of skills, or should I run `/reload-skills` to resend them all?**

You don't need the command for that purpose. Claude Code 2.1.304 (October 19, 2026) changed compaction so that Claude is sent the skill list again once the compaction is done. The same release narrowed what `/reload-skills` sends: only skills that are new or have changed, rather than the whole set. So compaction itself restores the skill list, and `/reload-skills` is the command to run after you add a skill or edit an existing one.